# Design note: keeping secrets on the Agent Proxy VM

Claude Code's self-hosted Agent Proxy (public beta) holds private keys on its Linux VM. The setup confines them with four rules.

**Dedicated certificate authorities.** The proxy requires an interception CA and a serving CA. You generate new ones whose only user is the proxy, and you leave your corporate root and intermediate CAs out of it.

**Public and private files are separated by mode.** In `/etc/agent-proxy`, the certificates `interception-ca.crt`, `serving-ca.crt` and `tls.crt` have mode 644. The listener's `tls.key` and `interception-ca.pem`, which joins the interception CA's key to its certificate, have mode 600 and are owned by `agent-proxy`. Those two remain on the VM, and nothing copied off it may contain `PRIVATE KEY`.

**One unprivileged account runs the service.** The systemd unit at `/etc/systemd/system/agent-proxy.service` includes these lines, with the placeholder replaced by the full path of that account's `claude`:

```ini
User=agent-proxy
Group=agent-proxy
ExecStart=<the proxy account's claude> self-hosted-agent-proxy run
```

The ability to change the proxy's program, settings and request hooks is limited to root and this account.

**The Agent Proxy key has one home.** This key, issued on claude.ai, lives only in a file on the VM that no account but the proxy's can read. You write it there from your own terminal, through a prompt that does not echo input. The following routes are ruled out:

- passing it on a command line or pasting it into chat
- sending it through a cloud run-command service or `tee`
- typing it at a `sudo` or SSH password prompt
- reading it in a shell or script with `set -x` or any other tracing enabled